# Questions and answers: testing outside Claude Code when a gateway connection fails

Some failures between Claude Code and an LLM gateway, the proxy an organization runs in front of the model provider, are easiest to diagnose by repeating one step in a terminal.

**Claude Code goes quiet for a while and then reports a connection error. Why the delay?**
It is retrying with backoff. The eventual message is `Connection refused — a firewall or proxy may be blocking it (ConnectionRefused)` if nothing answers at the base URL, or `Can't reach the API server — check your internet or DNS (ENOTFOUND)` if the hostname doesn't resolve. The code in parentheses can differ. A curl request to the gateway skips the wait and fails immediately with the same cause, which is a wrong address or a VPN or firewall blocking the path. Ask the gateway team to confirm both the URL and the network path.

**How can an HTTP 200 be an error?**
`API returned an empty or malformed response (HTTP 200)` says that the body wasn't a Claude API response. The gateway, or a proxy along the way, often served an HTML login or error page. Send a curl request to test it, then repair the gateway route responsible.

**What should I run when the key helper fails?**
Run the command from the `apiKeyHelper` setting directly. Claude Code shows `Your apiKeyHelper script is failing`, or writes `apiKeyHelper failed:` to stderr in non-interactive mode, when that command yields no usable key, and its requests then carry a placeholder key. If the output mentions an expired session, re-authenticate with the credential provider.